# A conversation about moving a Claude Code session to a phone

Two colleagues, both on a Team plan where an Owner had enabled Remote Control, sat at a terminal running Claude Code. Remote Control lets a phone or browser continue a session that runs on the local machine.

"I ran `/remote-control` a while ago," Dana said. "How can I tell it's still connected?"

"An interactive terminal session shows `/rc` in the footer while it's connected, and that indicator links to the session on claude.ai," Omar said. "You're using fullscreen rendering, so scroll up to the top of the conversation. If the window is too narrow for the indicator, it's hidden."

"Found it. Now I need the link for my phone."

"Type `/remote-control` a second time. On a connected session that opens a status panel with the session URL and a QR code. The same panel has the option to disconnect Remote Control, and your local session keeps running if you use it."

"Which should I use, the URL or the code?"

"The URL works in any browser and takes you to claude.ai/code. Scanning the QR code opens it in the Claude app. You can also look up the session by name in the session list, either at claude.ai/code or in the mobile app's Code tab. If you had started the server with `claude remote-control` instead, spacebar would toggle the QR code."

"I don't have the app yet."

"Run `/mobile` here in Claude Code. It displays a separate QR code for claude.ai/mobile, which opens the right app store for your phone."